On match days, a fantasy cricket assistant running `claude-opus-5-6` fields questions such as "who should I captain?" The developer wants two things: fresh team news checked eagerly, and never more than three lookups in one turn. So far both wishes sit in the instructions as plain sentences.

The web search tool on the Messages API has a separate control for each wish. The system prompt steers the tendency: it can encourage Claude to search more readily or to prefer answering directly. Eagerness for team news therefore stays in the prompt. The ceiling belongs in `max_uses`, which enforces a cap on the number of searches in a turn and is set on the tool entry in `tools`:

```python
tools=[{"type": "web_search_20250305", "name": "web_search", "max_uses": 3}]
```

Web search in Claude Managed Agents comes without `max_uses`.